Finding the ID of a Claude Enterprise group, for instance to assign it on an invite, starts with listing the enterprise's groups. The list covers groups the enterprise made itself as well as `scim` groups that its identity provider manages. An Enterprise Admin API key with the `read:rbac_groups` scope can send `GET /v1/organizations/rbac_groups`. Python SDK users reach it through the beta namespace, with `client = anthropic.Anthropic()`:

```python
for group in client.beta.organization.rbac_groups.list(limit=20):
    print(group.id, group.name)
```